**Q: I'm new to this plugin. What's the first thing math-olympiad does with a problem, before it tries to solve anything?**

It checks the interpretation. In step 1 of its workflow, the math-olympiad skill from Anthropic's anthropics/claude-plugins-official repository lists 2-3 ways the problem could be read and asks whether each reading is trivial. If one reading makes the problem easy and another makes it hard, the hard one is treated as almost certainly intended. The interpretation being solved must then be stated, along with why it is believed to be the intended one.

As support, the skill cites the Aletheia case study, which it says found that 50 of 63 "technically correct" solutions were for the wrong interpretation. It adds that olympiad problems often have a trap easy reading.